**I'm new to MCP. I finished signing in through my browser, went back to Claude Code, and the `/mcp` menu now shows an error with two different addresses. How do I read it?**

It probably looks like this, in the server's menu under `/mcp` once the browser step is over:

```text
Issuer mismatch in authorization response (RFC 9207): expected "https://auth.example.com", received "https://other.example.com"
```

During an MCP OAuth sign-in, the authorization server redirects back to Claude Code, and that redirect can include an `iss` parameter naming the issuer. The `expected` address is the issuer Claude Code took from the server's OAuth metadata. The `received` address is the `iss` value that arrived on the redirect. The message appears when the redirect's `iss` doesn't name the expected issuer.